Priya runs desktop support for a logistics firm. Its laptops fetch their Claude Desktop settings from an internal server at launch, and she got past the server's login by writing a username and password into the address itself.

Claude Desktop on third-party (3P) deployments has a dedicated key for this. The server she uses is a bootstrap server, the HTTPS endpoint named in `bootstrapUrl`. The key `bootstrapHeaders`, shown as "Bootstrap request headers", holds HTTP headers that the app sends on every bootstrap config fetch, and it is meant to replace `user:pass@` in the URL. Its type is an object of name → value, so Priya removes the credentials from `bootstrapUrl` and adds the header name and value that her server checks.

The key exists since version 1.32885.1 and belongs in an MDM profile or the local configuration file. Header values are masked in diagnostics and telemetry.